**Q: Our cloud sessions in Claude Code on the web connect to a very old server that only supports DSA. How long will that keep working?**

Plan on it stopping in early January 2027. Claude Code 2.1.353 (December 18, 2026) deprecated connections from cloud sessions in Claude Code on the web to servers that support only DSA or the original Diffie-Hellman. Those connections end on or after January 4, 2027.

The fix is on the server's side: update such servers by that date. "On or after" means that January 4 is the earliest day the connections can end, so treat it as the deadline. The deprecation is about servers that support nothing beyond DSA or the original Diffie-Hellman.